**Decision guide: where does `offline_access` belong in an MCP deployment?**

The `offline_access` scope lets a client explicitly request a refresh token. It exists in OpenID Connect (OIDC) and in Authorization Servers that adopt the OIDC convention, where it works in addition to ordinary OAuth logic. Pure OAuth 2.1 has no standard equivalent: the Authorization Server decides from its policies and from client capabilities such as the `refresh_token` grant type in client metadata. Model Context Protocol (MCP) proposal SEP-2207, created 2026-02-04, settled which parties should use the scope.

**You are building an MCP server (an OAuth 2.0 Protected Resource).**

- *In the `scope` parameter of a `WWW-Authenticate` header?* It SHOULD NOT appear, since no resource requires refresh tokens.
- *In `scopes_supported` of your Protected Resource Metadata?* It SHOULD NOT appear there either. The scope is not specific to a resource and concerns only the client and the Authorization Server.

**You are building an MCP client.** Ask three questions:

1. Can the client store refresh tokens securely?
2. Does it want a refresh token?
3. Does the Authorization Server metadata contain `offline_access` in `scopes_supported`?

With three yes answers, the client MAY add `offline_access` to the scopes obtained from the resource server before it makes authorization requests. The permission does not cover other cases, and even when it applies the Authorization Server can still decline to issue the token.

**A field name to keep straight.** `scopes_supported` occurs in two documents. The one in Authorization Server metadata is what a client inspects for `offline_access`. The one in Protected Resource Metadata belongs to the MCP server and should omit it.

SEP-2207 reflects the design as accepted; the current MCP specification and its changelog govern later changes.